# Troubleshooting skill and plugin scans in Claude Desktop on 3P

With the managed-configuration key `skillScanningEnabled` on (boolean, version 3.1623.0 and later), Claude Desktop on 3P security-scans every skill or plugin a user creates or uploads before allowing its use.

**A user's upload cannot be used.** It may have failed the scan, since failures are blocked.

**A skill works but shows a caution.** There are two causes. The scan may have judged it possibly unsafe, which leaves it usable with a caution. Or it may contain files the app does not scan and flags: most programs and archives, and files such as `.docm`.

**A skill or plugin was never scanned.** Check whether it falls outside the scan. The app skips:

- marketplace plugins
- anything saved before the key was turned on
- files changed any other way, for instance by a Code session
- skills in `.claude/skills` folders
- files named as PDFs, Office files, databases, lock files or most media types

**Something unsafe passed.** Detection quality depends on the organization's model.

**Usage rose after enabling the key.** Scan tokens are charged to the user's usage and token limit.

**The collector shows no scan records.** Records are sent only when `otlpEndpoint` is set and `otlpDesktopLogLevel` is not `off`. The collector then receives one record for each finished scan, containing the name, a scan id, the verdict and the model's summary. That summary may quote the scanned files.